Resuming setup keeps bringing back the same rejected bucket name for a wine-cellar inventory app's developer, whose test fails with "Another organization's External Storage".

**Finish setup** in the Claude Console retains the AWS account and bucket name that you entered, so a rename has to begin from **Connect storage**. For customer-owned Amazon S3 storage in Enterprise Frontier Safeguards (EFS, beta), a new bucket name, with a key and roles of its own, is the remedy in three situations:

* **Test setup** fails again after you confirm that you deployed the dialog's file and retest.
* No other Anthropic organization has used this AWS account.
* At workspace save, it's the only failed check under **Sealed Safety Data storage**.

If the replacement bucket fails **Test setup** identically, tell your Anthropic account team. A lone failure of this check under **Safety Case and Transcript storage** also goes to the account team.